An operations lead at a games studio runs a script that changes which storage a Workspace in the Claude API uses. A colleague happened to edit the same setting at that moment, and the script got a 409. He needs to know whose change won.

The error code was `storage_changed_concurrently`, one of the Claude API's beta External Storage errors (External Storage is a bucket in the organization's own cloud account). It has HTTP status 409 and means another request changed this storage setting while his was running, so his request left the setting as it is. He should read the Workspace to see the current value, then send the request again if he still wants his change.